Sessions in Claude Managed Agents (beta) hold state, and nothing in a session's transcript goes away before you delete it. That persistence is the background to the retention status of event deltas, the opt-in live preview of agent response text. Unless the deployment is self-hosted Managed Agents under Legacy ZDR, the feature is classed as not eligible for Zero Data Retention, abbreviated ZDR.